Compilation of a new schema adds latency to the first Claude API request that uses it with structured outputs, the feature that holds responses to a JSON schema. The cost is normally paid once, and later requests with the same schema draw on a 24-hour cache. Claude Opus 5.6 and Claude Sonnet 5.6 are the exception: they can compile the same JSON output schema again on a later request, and compiling often can return a 429 or 529.